**Env var to kill Claude Code fast mode completely?**

Set `CLAUDE_CODE_DISABLE_FAST_MODE` to `1`:

```bash
export CLAUDE_CODE_DISABLE_FAST_MODE=1
```

With that variable set, fast mode is disabled entirely in Claude Code. Fast mode is the high-speed configuration for supported models that delivers responses up to 2.5x faster in exchange for a higher per-token price, and it is normally toggled with the `/fast` command.

The variable is one option alongside the organization-level controls. Console organizations manage fast mode through an admin at **Capabilities > Claude Code**, and Team and Enterprise organizations manage it through an Owner at **Organization settings > Claude Code**.